Claude Code v2.1.248 is the minimum version for two local sessions to message each other when you use Amazon Bedrock, Claude Platform on AWS, Google Cloud's Agent Platform or Microsoft Foundry. The same minimum holds for a session that has feature-flag fetching off. No provider is excluded from this local case: cross-session messaging between sessions on one machine works on all of them once the version requirement is met.